While chasing a bug, Mei hooks her editor, Visual Studio Code, up to Sentry and afterward to a program that reads files on her disk. She wonders whether the second connection reuses or replaces the first.

It does neither. Visual Studio Code acts as a host in the Model Context Protocol (MCP), meaning the AI application that manages MCP clients. When it connects to the Sentry MCP server, the Visual Studio Code runtime instantiates an MCP client object, and that object maintains the Sentry connection. When it subsequently connects to another server, such as the local filesystem server, the runtime instantiates an additional MCP client object for that second connection. Mei ends up with two client objects inside one host, each holding a dedicated connection to its own server.